Step 6 of receive mode in the `/ip-legal:cease-desist` skill, part of Anthropic's claude-for-legal ip-legal plugin, writes a triage memo on an incoming cease-and-desist letter to this path:

```
<matter-folder>/cease-desist/inbound/<slug>/triage.md
```

When matter workspaces are turned off, the memo is written at practice level instead. The memo template begins with two blocks ahead of the title: a work-product header, which differs by the user's role according to the plugin config, and then a privilege inheritance block.